**Who picks the ID when a task is created?**

*Experienced dev, first time with the Python Agent SDK's `TaskCreate` tool. Does the caller supply a task ID, and can extra data be attached?*

The input has no ID field. The ID is assigned on creation and comes back in the output's `task` object, next to `subject` and an optional `description` that Claude Code saved (that key needs Python Agent SDK 0.2.177 or later, plus Claude Code v2.1.317 or later if you set `cli_path`).

Inputs are `subject`, a short title, and `description`, the detailed body. Two are optional: `activeForm`, a present-tense label displayed while the task is in progress, and `metadata`, a dict for arbitrary caller data. From Claude Code v2.1.268, `TaskCreate` requires opting in except on Claude Opus 4.7, Sonnet 4.6, Haiku 4.5, and earlier models.